The treasurer of a flying club is organising a group trip and has two candidate destinations. Members want to know which will cost less, and also whether they can get into town easily after landing. Airfield Directory, a Claude marketplace plugin for general aviation pilots, covers both questions with two kinds of information. For cost, its listing says users can compare landing fees and fuel prices, and it names Aerops as where those figures come from. For practical matters on the ground, it offers community pilot reports, which the listing describes as carrying insider tips on transport, facilities and local quirks. The treasurer can set the Aerops fees and fuel prices for both airfields side by side, then read the pilot reports for each before choosing.